The lbo-model skill in Anthropic's anthropics/financial-services repository lists, as a core principle, that every calculation in an LBO (Leveraged Buyout) model must be an Excel formula. Claude is told never to compute a value in Python and hardcode the result into a cell. In openpyxl the contrast looks like this:

```python
cell.value = "=B5*B6"  # formula string: correct
cell.value = 1250      # computed result: not allowed
```

The stated reason is that the model must be dynamic and update when inputs change. Numbers that should come from other cells must likewise be cell references, not typed figures.